**Hosting the Claude Desktop offline package in your own apt repository**

To deliver offline Linux versions of Claude Desktop on third-party (3P) through a repository that you run, prepare each release in order: download the new `.deb`, verify its signature, rename it, and add it to the repository. The renaming tool is `dpkg-name`, which comes with `dpkg-dev`. Devices should accept the repository only with a valid signature, so sign it with your own key and point every device's apt source at that key through `signed-by`. Leave out `trusted=yes`, which removes that signature requirement.